Requests to the Claude API that go over raw HTTP, or through a client other than the Anthropic SDK, can still have their API spans connected to your OpenTelemetry trace. SDK users get the connection by calling the SDK inside one of their spans. Without the SDK, you pass the context along yourself: inject the active span's trace context into the outgoing headers, where it travels as `traceparent`.